**I connected my work Microsoft 365 account to Claude a while back. It reads my mail fine but has no tools for sending anything. Did I miss a setting?**

The missing piece is on the admin side. Write tools are the Microsoft 365 connector tools that let Claude act, such as sending email, managing calendar events, updating files, or posting in Teams. On a work or school account they need two steps: a Microsoft Entra administrator has to consent to updated permissions, and your organization has to enable write tools for your account. If you connected before write tools launched, or before the Teams write tools launched, ask your admin to complete both steps. Until write tools are enabled, the integration is read-only.